**Anatomy of a Programmatic Tool Calling response**

Programmatic Tool Calling (PTC) on the Claude API lets Claude write code that invokes tools from inside the code execution environment, so that a tool invocation does not need its own round-trip through the model. One assistant message can therefore contain several kinds of content block. The Claude Cookbook's PTC example, published November 24, 2025 and run with `claude-sonnet-4-6`, includes a message with six blocks:

| Block | Type | Content | Caller |
|---|---|---|---|
| 1 | Code Execution Result | Output of the previous script (exit 0) | none shown |
| 2 | Text | Claude says it will check for custom budget exceptions | none shown |
| 3 | Server Tool Use (`srvtoolu_` ID) | A new Python script | direct |
| 4 to 6 | Tool Use (`toolu_` IDs) | `get_custom_budget` calls | code execution environment |

The caller, as the cookbook's visualizer labels it, records where a call came from. Block 3 holds the script that Claude wrote, and its caller is "direct". Blocks 4 to 6 were triggered by that script, so their caller is "code execution environment".

Calls made from code stay visible in the response. Each one is a separate Tool Use block with its own ID, the tool name and the JSON input. Block 4, for instance, has the ID `toolu_01EaaJ3SikeniibPsEdAqXo8`, names `get_custom_budget` and carries `{"user_id": "ENG003"}`.

All three Tool Use blocks came from a single script. It built one task for each of three employee IDs and ran them with `await asyncio.gather(*budget_tasks)`. The three calls arrived together in this one message, whose stop reason was `tool_use`.